**Our fleet is a mix of current Microsoft 365 and some older Office installs. Is opening devtools on the Claude add-in the same procedure on every Windows machine?**

No. Per the debug command of Anthropic's claude-for-msft-365-install plugin, the method depends on which WebView engine, the embedded browser that hosts the add-in, Office is using. Current Microsoft 365 on Windows 10/11 with the WebView2 runtime gets Chromium, which is the common case; there you right-click inside the task pane and choose **Inspect**. Older perpetual Office, or a machine without the WebView2 runtime, may still be on IE11/Trident, where you attach to the Claude Office add-in through the IEChooser tool instead.